A proposed ERP rule should never show `?` as a placeholder; unknowns get resolved with the user first. To that end, noise candidates like SPAM and IGNORED are listed with transaction counts so the user can choose which to ignore, and gaps are raised early, namely assets that lack an inventory account and tags that match nothing in the chart of accounts. These instructions to Claude are Steps 4d ("Ignore Rules") and 4e ("Missing Coverage") of `tres-erp-rule-suggestions`, the ERP rule mapping skill in the TRES Finance plugin for Claude Code.